A dependency bot at a language-learning startup bumps every Anthropic tool type to the latest date it can find, treating them like package releases. The lead engineer suspects this is too blunt.

She is right. On the Claude API, a new `_YYYYMMDD` version appears when a tool's behavior, schema or model support changes, and older versions remain available so existing integrations keep working. Versions relate in five ways:

- Capability-keyed: old and new are both current, as with web search.
- Model-keyed: the target model decides, as with `text_editor_20250728` (Claude 4 and later) and `text_editor_20250124` (earlier models).
- Variants: the regex and BM25 tool search types, where neither supersedes the other.
- Legacy: the Python-only `code_execution_20250522`.
- Successor: `computer_toolset_20260801` follows the beta computer use versions.

The bot should flag new dates for review, and a person should decide by capability and model.